# Decision guide: does this Claude Code `400` need action from the gateway operator?

When the upstream behind an LLM gateway rejects a beta field or an `anthropic-beta` value, the right response depends on what the message names.

**The message is about effort.** Claude Code resends the request once without `output_config.effort` and its `anthropic-beta` value, and later requests omit them. Your gateway needs no change if it forwards the `400` unmodified and the message does one of the following:

- names `output_config.effort` alongside `Extra inputs are not permitted`
- says the model doesn't support the effort parameter
- starts with `Unexpected value(s)` and lists `effort-2025-11-24` for the `anthropic-beta` header, which requires v2.1.310 or later

**The effort `400` keeps recurring for some developers.** Check their `ANTHROPIC_BETAS` variable. If it lists `effort-2025-11-24`, they keep sending the value and keep receiving the error. Have them delete that entry.

**The message is about context management.** Claude Code resends once without the `context_management` field and its `anthropic-beta` value, then omits both from later requests. It identifies the rejection by its message, such as one containing `context_management: Extra inputs are not permitted`. Versions before v2.1.304 did not retry this rejection, so confirm the version when a developer reports it.

**The message names a beta tool field other than `defer_loading`, such as `strict`.** Action is needed here, because the `400` reaches the developer. Your log may first show the request again without the tool search fields. To stop sending such fields, have developers set:

```bash
export CLAUDE_CODE_DISABLE_EXPERIMENTAL_BETAS=1
```